**Comparison: identifiers in the `sources` block of `anthropic_beta_claude_tag_slack_channel`**

In the public beta of the Anthropic Terraform provider, the data source `anthropic_beta_claude_tag_slack_channel` describes a Slack channel set up for Claude Tag. Its read-only `sources` attribute says which settings level each setting's value comes from. Four kinds of level carry identifiers, and they differ in field name, prefix and meaning.

| Level | Field | Starts with | Meaning |
|---|---|---|---|
| `slack_channel` | `slack_channel_id` | `slch_` | The channel's identifier |
| `slack_parent_channel` | `slack_channel_id` | `slch_` | The parent channel's identifier |
| `slack_workspace` | `slack_workspace_id` | `slws_` | The workspace's identifier |
| `slack_grid_channel` | `slack.channel_id` | `C` or `G` | Slack's identifier for the channel |
| `slack_grid_channel` | `slack.workspace_id` | `T` | Slack's identifier for the workspace the channel is in |

The first two levels share both a field name and a prefix, so only the enclosing attribute tells them apart. `sources.guest_policy.slack_channel.slack_channel_id` is the channel's identifier, while `sources.guest_policy.slack_parent_channel.slack_channel_id` is the parent channel's. The parent and workspace levels each hold a single read-only string, with the same shape under `sources.environment_id`, `sources.guest_policy` and `sources.instructions`.

The `slack_grid_channel` level is the exception. It wraps its values in a read-only `slack` block, described as "Slack's own identifiers for the channel under that other workspace." Those values follow Slack's formats: a channel looks like `C0456EFGH` and a workspace looks like `T0123ABCD`. Neither uses the `slch_` or `slws_` prefix found at the other three levels.